An agent config in Claude Managed Agents is the definition of an agent. It holds four things: the tools, the skills, the model and the system prompt. Agent configs are reusable, so one definition can serve many sessions (a session is one run of the agent), and they are versioned. The sandbox is not part of an agent config; it belongs to the separate environment config.